**Attaching a poster to a web form**

Mateo organizes a film festival and submits event posters through a city listings form. He wants his browser agent to fill the form's attachment field, and wonders whether pointing at its position on screen is enough.

It isn't. The `file_upload` tool in the Claude Messages API's browser toolset sets the value of a file-input element to one or more files, and its `BrowserFileUploadInput` requires the `target` to be an element reference, a `BrowserRefTarget`. That reference comes from a prior `read_page` or `find` result.

```json
{
  "target": { "type": "ref", "ref": "ref_7" },
  "paths": ["/posters/opening-night.png"]
}
```

At least one of `paths` or `document_ids` is required. `paths` holds file paths on the browser executor's filesystem, and `document_ids` holds references to files the harness has staged. The optional `tab_id` defaults to the active tab when omitted, as it is in Mateo's example.